**Q: Top of the applying-brand-guidelines SKILL.md in claude-cookbooks: what's there?**

YAML frontmatter, a block of metadata set between two `---` lines. In the applying-brand-guidelines example skill in the anthropics/claude-cookbooks repository, it holds two fields, `name` and `description`:

```yaml
---
name: applying-brand-guidelines
description: This skill applies consistent corporate branding and styling to all generated documents including colors, fonts, layouts, and messaging
---
```

After the closing `---`, the Markdown instructions begin under the heading "Corporate Brand Guidelines Skill". Those instructions contain the actual brand rules for the sample company, Acme Corporation, such as the color palette, the typography and the document standards. The frontmatter only names the skill and says what it does.